**Estimating how long a quoted part takes to make**

A plant quoting a make-to-order job needs to know how much time the part will take to produce. Claude for Manufacturing, a plugin in the anthropics/claude-plugins-official repository on GitHub, meets that need by having Claude model the customer's part in CAD for internal use only. The customer never receives this model, the customer's drawing stays untouched, and the model does not count as the customer's design. This work happens in step 7 of the plugin's rfq-to-quote skill, which the skill names the design step.